The monthly bill for a news site's headline suggester, built on the Claude API, has outgrown its budget line. Editors are happy with the headlines. The developer assumes that the team's eval, a scored set of test articles, is only useful for raising quality.

Eval hill-climbing, reached through the `/claude-api hillclimb` command, covers this goal too. It repeatedly runs a fixed eval, reads failures and changes the app's codebase in order to move one number. That number is usually the quality score, pushed up, but just as often it is cost or latency, pushed down.

A cost or latency target carries a condition: quality has to hold. For the headline suggester, the developer names cost as the number to lower, and the quality score becomes the constraint. A change that saves money while producing worse headlines on the eval does not meet the goal.